Filling unused fields with `null` when updating a Claude API service account has a side effect: the account's description is erased and stored as an empty string, while its role stays the same. To preserve the description, leave that key out of the body entirely. The asymmetry comes from the Update Service Account endpoint (`POST /v1/organizations/service_accounts/{service_account_id}`), where `description: null` means "clear" and `organization_role: null` means "leave unchanged".